Making an MCP server available to others raises several questions that Claude Academy addresses in one place: how the server gets a URL, which sign-in option it should use, how data moves from one MCP tool to another, and how to stop long-running tools from timing out. Each of those four topics has its own lesson. They appear in the course "Build an MCP server", under the part titled "Serve it to other people".